When a sales, finance, legal, or marketing team wants Claude's skills and connectors for its role gathered in one place, the package that does this is called a plugin. Anthropic offers pre-built ones for those roles, among others, each covering the workflows that the role commonly runs. To find out precisely how a given skill behaves, a person can read its instructions directly, because a Claude plugin is stored as a folder of plain-text files.